**A date parser that chokes on warehouse output**

A mobile analytics developer feeds event times from Amazon Redshift into a parser that expects a `T` between date and time, and every row fails. A column of nested event properties also shows up as one long piece of text.

Both results match what the Amazon Redshift Data API returns, according to the redshift-api skill reference in Anthropic's claude-tag-plugins repository. Timestamps come back under the `stringValue` key of a result cell in this form:

```
YYYY-MM-DD HH:MM:SS[.ffffff]
```

There is no `T`, and the fractional seconds in brackets are optional. A `timestamp` column carries no zone, while a `timestamptz` column includes an offset, so the developer's parser must accept a space separator and handle the two types separately.

The nested properties use `super`, Redshift's semi-structured type. It is returned as a JSON string in `stringValue`, which the developer parses as JSON in a second step.